**One successful request with rewritten history guarantees nothing**

Either outcome, an error or none, is possible when Claude Haiku 5.5, Claude Sonnet 5.5, Claude Opus 5.5 or Claude Fable 5.1 receives a `thinking` block whose conversation was edited, and the next request may go the other way. First-use date narrows this on Vertex AI and Amazon Bedrock: projects and accounts starting with Claude there on or after August 31, 2026 get the 400, while older ones remain uncertain. All of this describes the preserved-thinking check when the request leaves `prefix_mismatch_behavior` unset.